Suppose only file uploads and new chats since April 1, 2026 are wanted, out of the hundreds of distinct activity types. The curl request repeats an array-bracket parameter for each type and adds a lower time bound:

```bash
curl -G "https://api.anthropic.com/v1/compliance/activities" \
  -H "x-api-key: $ANTHROPIC_COMPLIANCE_ACCESS_KEY" \
  -H "anthropic-version: 2026-10-21" \
  --data-urlencode "activity_types[]=claude_file_uploaded" \
  --data-urlencode "activity_types[]=claude_chat_created" \
  --data-urlencode "created_at.gte=2026-04-01T00:00:00Z"
```

Selecting by actor or organization follows the same once-per-value pattern with `actor_ids[]` and `organization_ids[]`, and other time bounds use `created_at.gt`, `created_at.lte`, or `created_at.lt`. Together these are the filters of Anthropic's Compliance API Activity Feed.